**Q: Installing Claude Code on my work Windows laptop and curl spits out `CRYPT_E_NO_REVOCATION_CHECK (0x80092012)`. Is the download server down?**

No, curl did reach the server. That error, along with its sibling `CRYPT_E_REVOCATION_OFFLINE (0x80092013)`, shows up when your network blocks the certificate revocation lookup, which is the step where curl checks whether the server's certificate has been revoked. Corporate firewalls often block that lookup, so a company laptop is a typical place to see it. The fix is to work around the blocked check. From a Command Prompt, add `--ssl-revoke-best-effort` to the `curl` command that fetches `install.cmd`, or switch to an installer that doesn't depend on curl's check, such as the PowerShell installer or `winget install Anthropic.ClaudeCode`.